Two account-level checks come ahead of sending Claude Opus 5.5 production traffic to Claude Fable 5.2. One is capacity: token limits are lower at every tier for Claude Fable 5.2, and its rate limit is separate. The other takes priority and concerns retention. Some organizations must first turn on 30-day retention for the workspace, or have their Anthropic account team confirm eligibility. Those are the organizations under a legacy zero data retention arrangement, called Legacy ZDR.